**I've administered CRMs for years and care mostly about the data model. Does Claude get any tools for the schema and fields through the Day AI Connector?**

It gets three. The Day AI Connector for Claude, listed in the Claude marketplace, includes `read_crm_schema`, `update_property_definition` and `create_custom_property`. As their names indicate, the first reads the CRM schema (the structure of the data in Day AI), the second updates the definition of a property, and the third creates a custom property. Day AI is an AI-Native CRM, and these schema and property tools sit beside separate tools for records, such as `create_or_update_person_organization` and `create_or_update_opportunity`.